Days became minutes or less for claims intake backlogs, and classifying an incoming document takes under a second. Those results, reported in Anthropic's customer case study, apply to carriers handling claims on DXC Technology's platforms after DXC brought in Claude. The case study links the speed to two further effects: claims that settle sooner have lower severity, and adjusters spend their judgment on the cases that need it instead of on every file.